A parking garage app shows drivers how many spaces are free. Its backend asks Claude Haiku 5.5 for a JSON answer and gives the model a tool, written in-house, that reads live occupancy counts. Reasoning was switched off with `{"type": "disabled"}`. Now and then the JSON comes back although the occupancy tool was never called, and the developer has added a retry loop to cover it.

This combination is a known weak spot: with thinking off, Claude Haiku 5.5 can skip a tool call that it needs when the output is JSON. A request that pairs JSON output with the developer's own tools should use adaptive thinking, where thinking is enabled. The request gets it by omitting the `thinking` field or by setting it explicitly:

```json
"thinking": {"type": "adaptive"}
```